An IT administrator at an engineering firm wants to know which recurring jobs will start in Auto mode once Claude Desktop moves to the Enterprise Admin Console and automatic import copies users' scheduled tasks.

A task that ran on Auto or in bypass permissions mode arrives on **Auto** if its tab offers that permission mode when the device migrates. The Claude tab offers Auto only if `autoModeEnabled` is `true`. The Code tab offers it unless `autoModeEnabled` is `false` or a managed Claude Code setting turns Auto mode off.

Such a task, if turned on, starts in Auto at its next scheduled time without asking the user. To prevent that, the administrator turns off **Allow Auto mode** (`autoModeEnabled`) on the **Capabilities** page, and in any permission policy that enables it, before users sign in. That disables Auto for every session and task.